Turning a text chunk into floating-point numbers that represent its semantic meaning takes one request from Python on Google Cloud's Vertex AI. In the `generate_embedding` function from the Claude Academy course on Claude with Vertex AI, the numbers are collected from the `values` of each item in `response.embeddings`, and an empty list comes back if `not response.embeddings` holds. The request itself goes to the `text-embedding-005` model through the Google GenAI SDK method `client.models.embed_content`.

```python
from google import genai

client = genai.Client(project="YOUR_PROJECT_ID", location="global", vertexai=True)

def generate_embedding(text):
    response = client.models.embed_content(model="text-embedding-005", contents=text)

    if not response.embeddings:
        return []

    return [e.values for e in response.embeddings]
```